**Tools in the Anthropic Economic Index plugin**

The Anthropic Economic Index plugin, a read-only plugin in the Claude marketplace, has nine tools for querying the Anthropic Economic Index, a public dataset on how Claude is used. In the order the listing gives them, they are:

```
econ_index_get_dataset_overview
econ_index_get_global_usage
econ_index_list_countries
econ_index_get_usage_by_country
econ_index_list_subregions
econ_index_get_usage_by_subregion
econ_index_get_occupation_usage
econ_index_list_top_work_tasks
econ_index_compare_regions
```